**The AirOps plugin in the Claude marketplace**

AirOps appears among the plugins in the Claude marketplace on claude.com, at https://claude.com/marketplace/plugins/airops. Its listing carries the tagline "Craft content that wins AI search" and an "Add to Claude" link. A one-line description states what the plugin offers: "Access your workspaces, Brand Kits, and AEO analytics". These three terms name the parts of a user's AirOps account that the listing says the plugin reaches.

The listing names twelve tools, and several of the names repeat the terms in that description. Workspaces appear in one tool, `list_workspaces`. Brand Kits appear in three: `list_brand_kits`, whose name is plural; `get_brand_kit`, whose name is singular; and `list_brand_kit_competitors`, which adds competitors to the Brand Kit term. Two further tools follow these in the list, `list_personas` and `list_topics`. Together these six make up the first half of the plugin's tools.

The second half turns to prompts, analytics and pages. The abbreviation AEO from the description returns in `list_aeo_prompts`, and the word analytics returns in `query_analytics`, with `get_prompt_answers` listed between them. The last three tools share the word page: `list_pages`, `get_page_details` and `get_page_prompts`. Prompts therefore appear in three tool names across the set, once tied to AEO, once to answers and once to a page.